**People are mid-conversation with Claude in our support channel right now. If I attach a Claude Tag Bundle, do I have to notify those sessions myself?**

Claude Tag does that for you. After a Bundle (a named set of access such as connectors, repositories, and plugins) is attached, Claude Tag tells the running sessions in that place that their access changed. It happens for both target types, so a Slack channel attachment and a Slack workspace attachment each trigger the notice.

Editing a Bundle's instructions works differently: only sessions that start after the update get the new text. Both operations are part of the Claude Tag API, a beta that only Claude Enterprise organizations can use.